**`client.messages.create` carrying an edit result (Python)**

`client.messages.create` is called again to hand Claude the outcome of a text editor tool edit. In the `primes.py` example with `claude-opus-5-6`, that call resends the earlier messages, the complete assistant turn with both its `text` and `tool_use` blocks, and an unchanged `tools` definition.

```python
response = client.messages.create(
    model="claude-opus-5-6",
    max_tokens=1024,
    tools=[{"type": "text_editor_20250728", "name": "str_replace_based_edit_tool"}],
    messages=[
        # Previous messages...
        # Assistant turn: text block and tool_use block
        {
            "role": "user",
            "content": [
                {
                    "type": "tool_result",
                    "tool_use_id": "toolu_01PqRsTuVwXyZAbCdEfGh",
                    "content": "Successfully replaced text at exactly one location.",
                }
            ],
        },
    ],
)
```